`inferenceGatewayOidcAuthFlow` (Gateway sign-in flow, since version 1.25927.0) determines how the identity provider (IdP) sign-in for a gateway runs in Claude Desktop on 3P. The value `browser` uses the system browser and is the default, and `broker` uses the OS Microsoft Entra broker. The key is deprecated: use `inferenceIdpAuthFlow` together with `inferenceIdpOidc` once every desktop in the fleet is on a release that reads them. The original key keeps working, with no end date set.